**Is tool use with thinking still a beta, and what's its ZDR status?**

*I had it filed in my head as experimental and never checked the data retention label.*

The Claude Messages API tool loop with thinking, in which Claude returns a `thinking` block and a tool call and your code sends the result in a second request, has the status stable. It is also ZDR eligible, where ZDR stands for zero data retention. That eligibility comes with a caveat: restrictions apply to the models that Anthropic calls Covered Models. The eligible label therefore shouldn't be read as unconditional for every supported model, and whether your chosen model is a Covered Model determines if those restrictions are relevant to you.